**True or false: five claims about limiting Claude's web search and web fetch**

Each claim below concerns `allowed_domains` and `blocked_domains`, the fields that tell Claude's `web_search` and `web_fetch` tools which hosts they may or may not reach.

**1. "A Managed Agents block list can hold 80 domains, because the cap applies only to allow lists."**
False. Managed Agents caps each list at 64 domains, for either field and either tool. This cap is one of the ways in which it departs from the Messages API.

**2. "A domain written with Unicode characters can go in a Messages API list but not in a Managed Agents list."**
True. Managed Agents takes ASCII domains only. The Messages API accepts Unicode entries, though it recommends against them.

**3. "In Managed Agents, `example.com/blog` is a fine entry for `web_fetch`."**
False. A domain listed for `web_fetch` in Managed Agents cannot include a path, whether it sits in `allowed_domains` or in `blocked_domains`. That rule is another difference from the Messages API.

**4. "Restricting domains in the Messages API starts with creating an agent toolset."**
False. The agent toolset, an agent's configuration of built-in tools, belongs to Managed Agents. In the Messages API, the developer sets `allowed_domains` or `blocked_domains` directly on the `web_search` or `web_fetch` tool in the request.

**5. "Both APIs need `managed-agents-2026-04-01` before domain lists can be used."**
False. That beta header is required for Managed Agents, where web domain restrictions are in Beta. The Messages API offers them with Available status and has no beta header listed for the purpose.